**I updated a plugin from a second terminal, and my open Claude Code session still acts like nothing happened. Shouldn't it notice automatically?**

It won't pick that change up by itself. A running Claude Code session works with the set of plugins it loaded when it started or when it last reloaded. Any time you install, update, enable, or disable a plugin outside the `/plugin` panel, you need to refresh that set. Either run this in the open session:

```
/reload-plugins
```

or start a new session. Until you do one of those, the files on disk under `~/.claude/plugins/` and your settings can be ahead of what the session has actually loaded.